A paralegal must assemble one exhibit bundle from five separate files, then break a long scanned binder into smaller parts. Several pages are sideways or out of order.

The page organization features of PDF Tools, a plugin in the Claude marketplace, match these chores. It merges multiple PDFs into one document, which produces the bundle; the tool list includes `merge_pdfs`. It splits PDFs either by exact page ranges or at regular intervals, so the binder can be cut at chosen pages or into even chunks; the tool is `split_pdf`. It also rotates and reorders pages, and `rotate_pdf_pages` is among its tools. When many changes are needed together, PDF Tools can apply a full page plan in one pass. The organized output is saved as a new file, which leaves the paralegal's originals intact.